**When the listed first model is also turned off**

Hannah inherited a Claude Desktop on third-party (3P) configuration at a game studio. The same Opus model appears at the top of the offered models and also among the blocked ones, and she can't tell which setting wins.

```json
{
  "inferenceModels": ["claude-opus-5-5", "claude-sonnet-5"],
  "deniedModels": ["opus"]
}
```

The block wins. `inferenceModels` lists what the model picker offers, and `deniedModels`, available in Claude Desktop 20.10192.0 or later, lists the models that are turned off. The picker leaves denied models out even if `inferenceModels` lists them, and Claude Desktop starts no chat, task, or Code session on them. The first list entry is normally the default model, but if it is off, the next model that isn't off takes that role. With this configuration, `claude-sonnet-5` is the default model.